Typed questions from a bus operator's planners already pass through the company's approval service before Claude answers. Then a developer noticed that last winter's timetable was slipping past as an attachment the service never saw.

The operator uses Inference hooks, available only to Claude Enterprise organizations, which hold content for an allow or deny verdict from the organization's AI security server. By default they cover prompts and tool calls. File checks, which are in beta, extend them to uploaded files, and an Owner or Primary owner turns them on during Inference hooks setup.

Failed file checks count toward the same circuit breaker as prompts and tool calls, and a trip stops every kind of check. An HTTP `413` is a failure, so with **Send file content** on, repeated large uploads can trip it. The server should accept the full request size; otherwise, lower **Largest file size (MB)**.